**Thinking types once a tool result comes back**

Adaptive thinking in the Claude API reasons after a tool result whenever the result calls for it, and this holds on every model that has adaptive thinking. The other three types differ at that point in the loop:

- Extended thinking, which is deprecated, appears after a result only with a beta.
- `"between_tools"` does no reasoning, but progress updates come back with text.
- `"disabled"` produces no thinking.